The `/ai-inventory` skill in the ai-governance-legal plugin assigns the EU AI Act limited-risk tier to chatbots interacting with natural persons, to deepfakes, and to emotion recognition and biometric categorization systems outside the scope of Article 5, the article on prohibited practices. Transparency obligations apply to systems in this tier. Anything that matches none of the earlier categories in the skill's ordered check is minimal risk.